An e-commerce team's deploy system can revert any binary with one click but leaves data files untouched. A developer plans to upgrade the checker for Anthropic's access records and wants rollback to work.

`axt-verify`, Anthropic's open-source verifier for the Access Transparency transparency log (beta), saves its progress and latest checkpoint, the log's signed summary, in the `--state` file. An earlier release should never be given a state file that a newer release has saved. It reports every event that was waiting for a checkpoint as a verification failure.

The safe preparation is copying the state file before the first run of the newer release:

```bash
cp /var/lib/axt-verify/25f6429a-3293-49bf-afed-cb312911554b.state \
   /var/lib/axt-verify/before-upgrade.state
```

If the team returns to the earlier release, it passes that copy with `--state`.